**Q: Our rule is to never retry a create call, because retries make duplicates. So what are we supposed to do with `create_outcome_unknown` from the Claude Tag API?**

Make an exception here and resend the request. The Claude Tag API, a beta for Claude Enterprise organizations only, returns `create_outcome_unknown` with status `503` when it couldn't confirm that it added a credential to the Bundle. The message spells it out:

```text
the credential may or may not have been stored; send the request again, which adds no duplicate
```

If the resent request comes back with `409` and `credential_already_exists`, the existing credential is usually the one that your first request added, and nothing more is needed. Its ID is in `error.details.credential_id`.